**Q: A colleague told me that a Campfire customer actually cried over bank reconciliation software. That sounds exaggerated. Did it happen?**

A: Anthropic's case study on Campfire does report it. One customer of the accounting software provider was moved to tears when describing Campfire's bank reconciliation functionality, calling it "life-changing." The customer said it eliminated work that had previously consumed 80% of their bandwidth. That 80% is one customer's account of their own workload, separate from the 90% reduction in bank reconciliation time reported for Campfire's customers overall. The feature is powered by Claude and works by parsing bank statements and identifying discrepancies.